**Reply to a founder who wants Claude login live by Friday**

Priya,

You asked whether we can add Claude as a sign-in option before the conference. I support building it, but I can't promise a public release on that date. Here is my reasoning.

The feature lets Claude users become our users. They sign up or sign in with a Claude account, starting from our connector in Claude or from our app or website. Three gains matter to us. People can register from inside Claude when they add a connector that has a Verified listing. Sign-up loses fewer people, because nobody has to create a separate login. And a customer uses one account whether they arrive through the connector or the site.

The schedule problem is a step that we don't control. The OAuth app that we register for sign-in starts in testing, and in that state only its test users can sign in. For anyone else to use it, we publish the app and Anthropic reviews it. A stage demo with a test user is realistic for Friday. Inviting the audience to sign up depends on that review.

Maturity is the second point. Signing in with Claude is a Beta Service, which means prerelease software. Its endpoints, parameters and behavior can change during the beta, and it might not be suitable for production use. It is provided under our agreement with Anthropic, such as the Commercial Terms of Service, together with the Service Specific Terms, and you should read both before we announce anything.

I propose that we demo on Friday, publish for review afterward, and announce once that is done.

Marcus